**What is Zocks, and who is it for?**

Zocks is an AI assistant built for financial advisors. It appears on the Claude Marketplace under the label "AI Platform for Financial Services" and is described there as powered by Claude. The company pitches the product as a way to automate operational work and grow a business with AI built for financial services. On adoption, Zocks says it is trusted by 5,000+ firms, which is the company's own figure from its Marketplace listing.